Student pilots at a flight school quiz themselves against the same aircraft handbook dozens of times a day. The study app calls Claude through Microsoft Foundry, and its developer would like to upload the handbook once and point to it, since the encoded file currently travels with every question.

The upload-once approach is the Files API: you upload the PDF and reference it by its `file_id` in a `document` content block. It suits large PDFs and ones used repeatedly, and it keeps request payloads small.

Claude's PDF support is stable on Microsoft Foundry, with one condition that matters here: `file_id` sources need a Hosted on Anthropic deployment. Before changing any code, the developer should check which kind of deployment the app uses. If it is Hosted on Anthropic, the handbook can be referenced by `file_id`. If it isn't, that source kind requires moving to such a deployment.